`ZM_RTMS_LOG_LEVEL`, `ZM_RTMS_LOG_FORMAT` and `ZM_RTMS_LOG_ENABLED` are the optional logging environment variables of the Zoom Realtime Media Streams (RTMS) SDK, as given in the `zoom-rtms` skill of the partner-built Zoom plugin (anthropics/knowledge-work-plugins). The level accepts error, warn, info, debug or trace. The format accepts progressive or json. The skill's example sets the enabled flag to `true`.

```bash
# Optional - Logging
ZM_RTMS_LOG_LEVEL=info                 # error, warn, info, debug, trace
ZM_RTMS_LOG_FORMAT=progressive         # progressive or json
ZM_RTMS_LOG_ENABLED=true
```